**If I ask the audit-xls skill to check my formulas, it just audits the whole workbook by default, right?**

No. The audit-xls skill, from the earnings-reviewer plugin in anthropics/financial-services, instructs Claude to use whatever scope you already gave. If you gave none, Claude is told to ask which one you want. There are three choices:

- **selection** covers just the currently selected range.
- **sheet** covers the current active sheet only.
- **model** covers the whole workbook and adds financial-model integrity checks such as balance sheet balance, cash tie-out, roll-forwards and logic sanity.

For a full-workbook audit, name the model scope in your request or pick it when Claude asks.